A daily digest, a nightly data sync and a weekly compliance scan are the kinds of repeating jobs Anthropic suggests handing to an agent on a timer. The operator stays in control once it is live: pausing, resuming and archiving are available at any time, and additional runs can be triggered on demand outside the schedule. This is the scheduled deployment feature of Claude Managed Agents.